**Our Mac users aren't admins, and Claude Desktop keeps asking them for an administrator password whenever it updates. We run a third-party deployment and installed it from the .dmg last year. What do we do?**

Deploy the `.pkg` of Claude Desktop 7.37095.0 or later over the existing install. In a third-party (3P) deployment, macOS shows standard users that prompt when the app sits in `/Applications` from the `.dmg` or came from an earlier `.pkg`. After the newer `.pkg` is in place, standard accounts get automatic updates with no prompt.

Some prompts can remain. On a Mac that several people share, macOS asks other standard users after one of them updates. With a bootstrap server or the admin console, macOS can ask a user until the app has downloaded that configuration once for them.